**A folder that should be there and isn't**

Unpacking the download for a planned beekeeping logbook assistant, a developer finds that the contents don't resemble what the single-machine setup steps expect. He considers recreating the missing pieces by hand.

The telltale sign for self-hosted Claude Managed Agents is the `compose` directory. The Docker Compose quickstart, which starts the server, its PostgreSQL database and sandbox workers for development use, has commands that match only a release archive containing that directory. An archive with no `compose` directory holds an earlier release, so the commands won't line up with it.

He should ask his Anthropic account team for the current release and begin from that archive. If he already had a deployment running on the earlier release, he would move it forward by following the upgrade procedure for self-hosted Claude Managed Agents.